"Claude Code in an Hour: A Developer's Intro" is a hands-on Anthropic webinar that is available on demand. Its intended audience is developers who are comfortable in a terminal and have some coding experience but are new to Claude Code, the tool that lets them delegate coding work from the terminal. Attendees need no AI expertise. Anthropic asks them to bring a codebase they care about.